**A deletion that a redeploy won't reverse**

If you might reuse a retired Amazon S3 bucket later, know that with CloudFormation you can't bring Anthropic's access back by running the template a second time; you need your Anthropic account team before choosing the bucket again. Access in Enterprise Frontier Safeguards (EFS), a Claude Platform beta, is ended by deleting the bucket's stack, an action that spares the bucket and its key. Look in your deploy command for the name, which is `anthropic-storage-<organization ID>` for fixed role names and `anthropic-storage-<RoleDigest>` otherwise.